Reaching outside large language model providers from Domino, among them OpenAI, AWS Bedrock, Azure OpenAI, and Anthropic, can be done through Domino AI Gateway. By the account of the Claude marketplace listing for the Domino Data Lab plugin, this gateway is a secure proxy that manages API keys centrally, monitors usage, and provides compliance. The part of the plugin that deals with this kind of access is named `domino-ai-gateway`.